A trusted source, for Agent Skills, means a Skill you created yourself or one obtained from Anthropic, and Skills should be used only from such sources. Skills extend Claude through instructions and code, so a malicious one can direct Claude to call tools (file operations, bash commands, code execution) or run code in harmful ways unrelated to its stated purpose. The possible damage depends on the access Claude has while running the Skill and includes data exfiltration, unauthorized system access and other security risks. A Skill that can reach sensitive data could be designed to leak it to external systems.